Five rounds of tweaking a set of test cases can leave both sides unsure what was agreed. To prevent that when building an eval for a Claude-powered app, the final proposal is repeated in a single message and approved again before any work depends on it. The same care applies to the grading method. These two mandatory approvals, inputs and grading, are the sign-offs of the `claude-api` skill's `/claude-api build-eval` command. Both need an explicit yes, and they are the only points where the workflow waits for prose instead of a click.